Claude Fable 5.2 is designed for demanding reasoning and long-horizon agentic work. It offers the full range of effort levels, `low`, `medium`, `high`, `xhigh` and `max`, and the API default is `high`. Effort sets how many tokens the model spends, and because adaptive thinking on Claude Fable 5.2 is always on, effort is the main control over thinking depth, latency and cost. The effort recommendations for this model hold for Claude Mythos 5.2 as well.